To see all Claude Code sessions at once, a user at the terminal can run:

```
claude agents
```

Someone already working inside a session does not need the command, because pressing the left arrow from any session leads to the same place. Both routes open agent view, the session-management feature that Anthropic released for the Claude Code CLI in May 2026.